**Benefits of automated debugging with Claude**

Automated debugging with Claude, run as a daily GitHub Action against production logs, offers five benefits:

- **Proactive monitoring:** it catches errors before you know they exist.
- **Time savings:** it eliminates manual log hunting and debugging sessions.
- **Clear documentation:** each fix comes with a detailed explanation.
- **Review process:** pull requests let you verify fixes before merging.
- **Continuous improvement:** it runs automatically to catch new issues as they arise.